The ANDA research track of the clinical-trial-protocol skill (Step 2B.3a, in Anthropic's anthropics/healthcare repository) handles generic drugs, ANDA standing for abbreviated new drug application. It tells Claude to query the FDA's Orange Book for the Reference Listed Drug (RLD). From that entry Claude extracts the NDA number and drug name, the active ingredients with their strength, the dosage form and route (for example tablet, oral), patent numbers and expiration dates, the exclusivity expiration, which is the date when a generic can be approved, and the TE code, the therapeutic equivalence rating.